# Briefing: Benchmarks and Scoring in the Unit-Economics Skill

**Context.** The unit-economics skill, found in the private-equity plugin of Anthropic's anthropics/financial-services repository, runs in five steps. It identifies the business model, computes core metrics, benchmarks them, synthesizes a revenue quality score and produces the output. This briefing covers the third and fourth steps.

**Single-threshold tests.** Two SaaS benchmarks have one bar each. The Rule of 40 adds growth rate to EBITDA margin and looks for a total above 40%. The SaaS Magic Number divides net new annual recurring revenue (ARR) by the prior period's sales and marketing spend and looks for a result above 0.75x.

**Tiered tests.** Four metrics have three tiers each.

- Net retention (NDR), the share of beginning ARR kept including expansion, is best-in-class above 120%, good above 110% and concerning below 100%.
- Gross retention, the same share without expansion, is best-in-class above 95%, good above 90% and concerning below 85%.
- LTV:CAC, customer lifetime value relative to customer acquisition cost, is best-in-class above 5x, good above 3x and concerning below 2x.
- CAC payback, the months needed to recover acquisition cost, is best-in-class under 12 months, good under 18 months and concerning over 24 months.

Payback is the one tiered metric where a lower number is better. The tiers also leave unlabeled gaps, such as an LTV:CAC between 2x and 3x or a payback between 18 and 24 months.

**Scoring.** Step four condenses the findings into a table in which each factor receives a score from 1 to 5 and a note. The six rows are recurring percentage, net retention, customer concentration, cohort stability, growth durability and margin profile, and a final row holds the overall score.